**A 400 error after rewriting the prompt history**

An application edits its system prompt, changes a tool definition or rewrites an earlier message, then sends the conversation to the Claude API again with Claude's previous thinking blocks included. The expected cost is a prompt cache miss, meaning the stored prefix no longer matches. The request can also fail outright with a 400 error. This outcome is tied to models with preserved thinking, where editing any of those three parts puts requests that return thinking blocks at risk of rejection.